Code Review, the Claude Code service for pull requests, reads no `REVIEW.md` at all when it can't confirm a repository's branch protection settings. No copy is chosen, so the root file, its included files and any subdirectory files are all left unread. One setup in this category is an unprotected default branch combined with a base branch that has only a classic branch protection rule.